Switching models can break a desktop automation whose tool declaration stays the same. An integration that declares `computer_20251124`, an earlier version of the computer use tool, gets a 400 error once it targets certain models, Claude Opus 5.5 on the Claude API among them. Those models reject all earlier versions and take only the toolset, so the request must declare `computer_toolset_20260801`:

```python
tools=[{"type": "computer_toolset_20260801"}]
```

That line is the `tools` argument of a Python SDK `client.messages.create` call.